When the returns flow in an online pet store's assistant misbehaves, three teams each assume another will fix it. The program manager needs a rule for who is responsible for which piece.

Anthropic's guide to the anatomy of effective commerce agents (September 2026) gives one: "Ownership follows the systems." Every skill (a procedure the agent learns) and every tool (a call into a system the business runs) has a single owner team. In the guide's example, pricing owns the promotion tools and the pricing skill, while care owns the order and returns tools and the customer-care skill. Under that arrangement, the returns tool goes to the care team.

The shared prompt is handled in two parts. A single platform-level owner holds the common parts, and a domain owner holds the domain-specific section.